**Which events do my keystrokes produce?**

*Experienced with Claude Managed Agents events, new to the `ant` CLI. When I type in the terminal view of `ant beta:sessions connect`, what actually reaches the session?*

Two keys map directly to events. Enter submits whatever you've typed as a `user.message` event. Esc, pressed while the agent is running, interrupts it with a `user.interrupt` event.

Because Enter sends, a line break needs another key. Use Alt+Enter or Ctrl+J to start a new line inside the message you're composing, then press Enter once the whole text is ready. Don't reach for Ctrl+C when you want an interrupt, since that key detaches your terminal and leaves the session running.